**Troubleshooting: a chart in a Claude Docs document shows old numbers**

*Symptom.* A colleague opens a shared Claude Docs document and reports that a chart's figures no longer match the data in the connected tool it came from.

*Background.* Claude Docs creates living documents, which are rich-text pages that you and Claude write together. It is available on paid plans, and on Team and Enterprise plans an admin must have the doc experience turned on. Claude can pull data from your connected tools into charts and diagrams on the page.

*Cause.* Nothing is broken. An embedded chart or diagram is a snapshot, not a live feed. It keeps the values it had when Claude built it and does not update on its own, however much the underlying data changes afterward.

*Fix.* Ask Claude to pull fresh data from your connected tools and update the chart. A request in the conversation works, for example: "Pull the latest numbers from my connected tools and update the chart in this doc." Repeat the request whenever the figures need to be current, because the refreshed chart is again a snapshot.

*Related check: the colleague can read the doc but cannot change it.* The person who shares an artifact decides what each recipient may do with it. Designs and decks offer three levels: view, comment, or edit. Docs offer two: view and edit. If the colleague should be working in the document alongside you, give them edit access. Changing sharing happens on desktop or web, not on mobile.

*Related check: the colleague cannot open the doc at all.* Artifacts are private until you share them, and anyone you share with needs a Claude account to open the artifact.